**Q: I'm fairly new here. I typed my working preferences into Cowork's Global instructions. Whose encryption key protects that text? My company uses its own key with Claude Enterprise.**

Anthropic's key protects it. Your company's customer-managed encryption key (CMEK) does encrypt Cowork in Claude Desktop, but the **Global instructions** are an exception. They are set at the account level and shared across all of the organizations you belong to.

The **Instructions for Claude** section of Personal preferences works the same way: it is an account-level setting, shared across your organizations and encrypted with Anthropic's key. If you belong to two organizations, both fields follow your account into each of them.